**Registering a log-only subagent tracker in the Claude Agent SDK**

Logging subagent completions in the Claude Agent SDK takes no filter pattern and no special return value. The callback prints what it needs and hands back `{}`. In TypeScript, the entry lists the callback and leaves `matcher` out, placed under the `SubagentStop` event key. Python expresses the same setup as `ClaudeAgentOptions(hooks={"SubagentStop": [HookMatcher(hooks=[subagent_tracker])]})`, where `subagent_tracker` is your callback.

```typescript
import { HookCallback, SubagentStopHookInput } from "@anthropic-ai/claude-agent-sdk";

const subagentTracker: HookCallback = async (input, toolUseID, { signal }) => {
  const subInput = input as SubagentStopHookInput;
  console.log(`[SUBAGENT] Completed: ${subInput.agent_id}`);
  return {};
};

const options = {
  hooks: {
    SubagentStop: [{ hooks: [subagentTracker] }]
  }
};
```